A developer who never asked for thinking may still find it in Claude Sonnet 5 responses. When Anthropic compared final-answer formats on a triage job in August 2026, the requests said nothing about thinking, yet about one response in two contained it, and its tokens were included in the output token count. The explanation is default behavior on the Claude API: a Claude Sonnet 5 request without a thinking setting leaves thinking at the model's default.